The Techpool plugin for Claude, which covers field service operations such as missions, schedules and timesheets, is set up by an administrator. Its Claude marketplace listing describes the rollout in one sentence: "Your admin installs it once; every tech has it." By that account, a company's admin performs a single installation, and each technician then has the plugin.